**Session budget errors: five cases, one status**

Session budgets in Claude Managed Agents (beta) are hard dollar caps on a session's list cost, its consumption priced at public list rates. Budget-related rejections all use status 400:

- A work-starting event such as `user.message` arrives while the session is at or over its budget.
- The cap is set at or below the consumed list cost.
- A budget is added to a session created without one, or re-added after removal.
- `amount` is not a positive whole number of cents, or `currency` is not `USD`.
- A budgeted create references a model with no public list price.